**`opentelemetry`, `opentelemetry_sdk` and `opentelemetry-stdout` beside the Anthropic Rust SDK**

These three crates give a Rust application the OpenTelemetry SDK and a console exporter for printing Anthropic SDK spans. They are needed when the application doesn't use the OpenTelemetry SDK yet. Their version is constrained: it has to match the version in the name of the Anthropic SDK's Cargo feature. For the `opentelemetry-0_33` feature, all three are added at 0.33:

```bash
cargo add opentelemetry@0.33 opentelemetry_sdk@0.33 opentelemetry-stdout@0.33
```